A proposal for an SEO engagement, paid ads, CRO, social, PR, email, copywriting or a content program counts as marketing work in Automations.app's Proposal & eSign Proposals plugin, which is available through the Claude marketplace. Of the six components that the plugin includes, the one that writes these proposals is marketing-proposals.